To hold human-written code and agent-written code to one team's quality bar, without enforcing that bar by hand, a team can define custom pre-merge checks and code guidelines that apply automatically. Both mechanisms are features of CodeRabbit, a Claude-powered code review platform listed in the Claude Marketplace, which offers them as a way to set consistent quality standards.